GitHub Enterprise Cloud with Data Residency, which covers organizations on `*.ghe.com`, is registered for Claude Tag the same way as a GitHub Enterprise Server (GHES) host. An admin with such an organization therefore follows the GHES host registration. Registering a GitHub Enterprise host with a Claude organization isn't fully self-serve, so the account team may need to be involved.